Suppose talk on a Model Context Protocol working group call turns to one company's projected prices, a prohibited topic. A participant who hears it is required to object, to insist that the objection appears in the minutes, and to leave the call should the talk carry on. The MCP Antitrust Policy demands this response to any discussion in a project meeting that appears to breach its rules or antitrust law.